`/resume` in Claude Code agent view (research preview) brings back a past session, but it fails with `isn't available in agent view` in four cases:

- it names an id or a search term
- the view is scoped with `--cwd`
- the view was started with `--safe-mode`
- the view was opened with a flag such as `--permission-mode` or `--settings`

For the first case, retype the command with nothing after it. For the flag cases, relaunch from your shell without the flag and then type `/resume` alone:

```bash
claude agents
```